**Splitting a Claude agent's work across subagents**

*Question:* My research agent looks into five companies one after another, and none of the five depends on the others. People keep saying "use subagents". What does that actually mean, and why would it be quicker?

**Answer:** A subagent here is a separate Claude API request with its own context that handles one piece of the task and returns only its finding. Give each company to its own subagent and run them concurrently. The main task then waits for the slowest of the five pieces, where the sequential version waited for the sum of all five. This works for independent subtasks. Watch cost as well, because each subagent reads its own context and that can add to the total.